**Q: Refusals come straight back to my code as though the Claude fallback middleware didn't exist. What are the quick things to rule out?**

There are two. Client-side fallback, a beta feature, is SDK middleware that takes a refused request and retries it on the models you list. It does nothing at all in either of these situations:

1. **The call is outside the beta namespace.** Such calls pass through the middleware untouched. Switch to a beta Messages method, for example `client.beta.messages.create`.
2. **The fallback list has no models in it.** An empty list turns the middleware off, even when you call the beta method.

Check which method each call site uses, then confirm that the list given to the middleware contains at least one model.